Access to Claude Fable 5 and Claude Mythos 5 was restored by Anthropic on July 1, 2026. Both models had launched on June 9, 2026: Claude Fable 5 (`claude-fable-5`) as a model open to all customers, and Claude Mythos 5 (`claude-mythos-5`) for Project Glasswing participants. Anthropic published a statement with more information at anthropic.com/news/redeploying-fable-5.